**I wrote the generating code myself and know what every slide holds, so why does Anthropic's pptx skill still insist on looking at pictures, and what comes first?**

The pptx skill in anthropics/skills reasons that after staring at the generating code you tend to see what you expect rather than what rendered. Its required visual QA converts the slides to images and inspects every one with fresh eyes, and it notes that a subagent works well for this if one is available.

Text that overflows or is cut off at a box or slide boundary gets checked first, since the skill calls it the most common defect and always user-visible. For a font the previewer renders unreliably, the preview is approximate, so trust the ~10% slack you left and not the apparent fit.